**Tool definitions and what they cost on the Claude API**

Every tool offered to Claude has a schema, and the Claude API renders those schemas into the request as input tokens. Four practices keep that cost, and the cost of what the tools return, under control.

The first is to describe each tool once. Since the schema is already in the request, a recap of the tools in the system prompt just inflates the prefix and should be deleted.

The second applies when schemas are numerous or heavy. Tool search, combined with `defer_loading` on the rarely used tools, loads a definition only when it is needed. The search step has a cost of its own, so the technique pays once schemas run past roughly 10K tokens, a size that MCP servers reach quickly. With fewer tokens than that, searching is overhead.

The third concerns measurement. The token-counting endpoint rejects server tools, so it cannot size a request that uses tool search. Send the request as an ordinary model call with `max_tokens: 1` and read the billed input tokens from it. The call is tiny, but it is paid.

The fourth is to design tools that return little. Compare two ways to expose insurance policies:

```text
get_all_policies()      broad: dumps every policy into the context
get_policy(claim_id)    narrow: returns the one that the task needs
```

Prefer the narrow accessor. Tools that return lists should accept `limit`, `fields` and `date_range` parameters so that a call can ask for less.

Deferring context is not automatically cheaper, because the model may spend extra turns fetching what it once read inline. Check each change against the project's eval.